**Sending `header` alone leaves `body` as it was**

An update that sends just `{"header": true}` to a vault credential in Claude Managed Agents (beta) does not switch body injection off, because fields left out keep their values. Body injection is on from the start if the credential was created with no location object. It matters because request bodies are often assembled from material the agent reads, which exposes the key more. Even with it off, code can use the key at each host the credential allows. The object that needs both `header` and `body` stated is `injection_location`.